`workflow_run.status_idle` might be the first status event that a dynamic workflow run sends in Claude Managed Agents (beta). The event means the run is paused, in the state called `idle`. For a run that is idle from the start, it might arrive after `workflow_run.created` and ahead of any `workflow_run.status_running`. A status event does follow `workflow_run.created`, but a client cannot assume that it will be the running one.